**The `match` block in Claude apps gateway policies**

`match` selects which users a managed policy in `gateway.yaml` applies to, based on claims in the user's JWT:

* `match: {}` covers every authenticated user.
* `match: { groups: [a, b] }` applies if the `groups` claim contains any listed group. It is case-sensitive and must use the identity provider's exact casing.
* `match: { email_domain: example.com }` compares the part after the last `@` in the `email` claim, case-insensitively, with one domain per policy.
* `match: { groups: [a], email_domain: example.com }` needs both conditions to match.